**Fields of a `log_keys` entry**

Each `log_keys` entry returned by `GET /v1/compliance/transparency_log/keys`, in the Compliance API's Access Transparency transparency log (beta), describes one checkpoint verification key with five string fields:

- `verifier_key` is the C2SP note-verifier string `<origin>+<key_hash>+<base64 key>`.
- `key_hash` is 8 lowercase hex digits.
- `fingerprint` is 64 lowercase hex digits, the SHA-256 of the DER `SubjectPublicKeyInfo`.
- `algorithm` is the key type, such as `ecdsa_p256_sha256` or `ml_dsa_65`.
- `public_key` is the base64 DER `SubjectPublicKeyInfo`.

A verifier skips any key whose algorithm it does not support.